Progressive disclosure is the principle for lowering input-token cost on the Claude API: send the model what the task needs and let it fetch the rest. One application is moving a large reference document out of every prompt and behind a tool or skill, so sections are retrieved on demand. Another is tool search with `defer_loading` on rarely-used tools, which loads their definitions only when needed.